Felipe, a systems administrator, placed a company settings file for Claude Code on a workstation, yet none of its values seem to take effect. The file is clearly there, and he needs to know whether Claude Code is reading it or passing over it.

He can run `/status`. Claude Code 2.1.243 added a `Skipped sources` line to that command. The line lists managed settings sources, for example `managed-settings.json`, that are present but not applied because a higher-precedence managed source is active.

If Felipe's `managed-settings.json` appears under `Skipped sources`, the file was found but another managed source outranks it. His next step is to look at that higher-precedence source, since it is the one Claude Code is applying.